**Q: How does the clinical-trial-protocol skill handle testing lots of endpoints, and how does it stress-test the main result?**

In Anthropic's clinical-trial-protocol skill (anthropics/life-sciences), the primary endpoint gets no multiplicity adjustment, meaning no correction for multiple testing. A study with multiple primary endpoints must specify an adjustment method or a hierarchical testing order.

The skill plans for 2–5 secondary endpoints, each analyzed in the Intent-to-Treat (ITT) population of all randomized participants. Their multiplicity strategy is one of three options: hierarchical testing in a specified order, Bonferroni/Holm adjustment, or no adjustment with the analyses treated as exploratory.

The primary result is tested through four kinds of sensitivity analysis: per-protocol, complete case, alternative missing data methods and unadjusted.